`declare module "*.css";` is a global declaration that the Zoom plugin's `ui-toolkit/web` skill gives as one example of configuring an app to allow CSS imports. The advice applies if TypeScript complains about importing the stylesheet of the Zoom Video SDK UI Toolkit inside a component, as the skill's Next.js/React example does:

```typescript
await import('@zoom/videosdk-ui-toolkit/dist/videosdk-zoom-ui-toolkit.css');
```

As an alternative, the skill suggests importing the CSS from a global entrypoint, such as the Next.js layout or `_app`, instead of inline in the component.